**The gateway key is configured, yet login is still blocked**

Omar added his gateway's required header to an OAuth server's config in Claude Code, but his browser shows the gateway's error instead of a login page.

For a Model Context Protocol (MCP) server behind an authenticating proxy (sign-in requires Claude Code v2.1.299 or later), Claude Code adds the configured headers, except `Authorization`, to the sign-in, token refresh and token revocation requests it sends to the server's origin. The origin is the scheme, host and port in the server's `url`.

A gateway can still stop sign-in at two points:

- **The authorization page:** it opens in the browser, which doesn't send the configured headers. This is Omar's case, so he asks the gateway's operator to let the page through without the header.
- **An authorization server on another origin:** if its gateway requires the header too, that operator must let OAuth requests through without it.